The prefilled lifetime in the Claude Console's Connect workload wizard is `token_lifetime_seconds=600`. It applies to the federation rule the wizard creates for Workload Identity Federation, which authenticates workloads to the Claude API with short-lived tokens. This value is shorter than the API default of 3,600 seconds, which takes effect when a request omits `token_lifetime_seconds`. The wizard also prefills `oauth_scope=workspace:developer`. Adjust either value if the workload needs a different scope or lifetime.